When Claude extracts claims from a forecast in Anthropic's Clinical Trial Forecast skill, the text it works on runs from the start of the report to the first Appendix heading. That portion is kept in a file, and the claim-extraction prompt names the entire file as the step's report input. The path given in the prompt is `report/claims_source.md`.